Priyanka works in regulatory affairs and is editing a protocol whose participants are enrolled in several groups. The draft blends the rules for removing one person with the rules for stopping a whole group in a single paragraph. Section 7.2, Participant Discontinuation/Withdrawal from the Study, in the NIH/FDA clinical trial protocol template from Anthropic's anthropics/healthcare repository asks authors to provide a list of reasons participation may be discontinued. It notes that it may be appropriate to give distinct discontinuation criteria for participants and for cohorts, which are groups of participants. When a protocol does so, both sets of criteria should be listed separately and the distinction between the two must be stated clearly. Priyanka rewrites the paragraph as two labeled lists and adds a sentence explaining how they differ.